# Worked example: trading a Premium seat between two colleagues on Claude Enterprise

Priya is an Admin in a Claude Enterprise organization. Her colleague Tomas needs higher usage limits for a busy project and asks which seat he has, because he can't find it in Claude. That is expected: on seat-based Enterprise plans, members below Admin have no place to see their own seat type and have to ask an Owner or Admin.

Priya opens **Organization settings > Members**. The **Tier** column, visible to Admins and above, shows Standard and Premium seats. Those names tell her the organization is on an older seat-based plan, provisioned before Enterprise moved to usage-based billing. New Enterprise contracts no longer offer Standard or Premium. Tomas is listed as Standard.

The plan has ten Premium seats, and all ten are assigned. Dana, who holds one of them, has agreed to move to Standard. Priya wants the exchange done without buying an eleventh Premium seat, so she uses "No seat assigned," the option that keeps a member in the organization but removes access to Claude until a seat is reassigned.

1. She changes Dana from Premium to "No seat assigned." Nine Premium seats are now in use and one is free.
2. She changes Tomas to "Premium." He takes the freed seat.
3. She changes Dana to "Standard," which restores Dana's access.

The organization still has ten Premium seats, Tomas has the higher limits, and nothing was purchased.